One overlooked cluster or host is enough to turn a certificate cleanup on a Claude Enterprise MCP tunnel into an outage. If that install still relies on the certificate authority (CA) being revoked, its requests fail at once, and recovery means either an Owner adding the CA back or you replacing it. To avoid this, collect the CA fingerprint from each install of the tunnel stack first, and only afterward ask an Owner or Primary Owner to carry out the revocation.